Planning for Enterprise Frontier Safeguards (EFS, a Claude Platform beta) comes before setup because some choices can't be undone. Three steps compare as follows:

* **Getting access for an organization:** the customer can't undo it alone. Removing access means contacting the Anthropic account team.
* **Attaching a customer-managed key:** permanent.
* **Using customer-owned storage:** partly reversible. The bucket can be changed or no longer used, but stopping takes the workspace off EFS.